**Diagnosing a merge that lowered the score**

A dropped rule in the combined prompt, or a tool description that has stopped explaining when the tool applies, is typically behind a regression after two subagents are merged. Finding which one means studying the traces of the regressed tasks first, with no edits made yet. Any fix the person approves is treated like every other change, scored as a separate variant and compared separately. A fix that fails to recover the score leads to a recommendation to revert, with the lessons recorded in `PLAN.md`. Step 2 of Anthropic's single-agent-loop-kit prescribes this sequence.